`userPluginUploadsEnabled`, the Claude Desktop on 3P managed-configuration key that controls whether users can add their own plugins, takes effect only while the app runs in third-party mode. That limit matters because a user who chooses Claude.ai at sign-in can leave third-party mode, and the key then no longer applies. Administrators who need to close that path look to a separate key, `deploymentMode`.